**Q: We run the Claude apps gateway, and I want the numbers developers see in `/cost` to agree with what the gateway's spend meter says. Is there a way to line them up?**

Yes, set `pricing:` in the gateway's `gateway.yaml`. Claude Code 2.1.268, released September 10, 2026, added this to the Claude apps gateway: once `pricing:` is configured, Claude Code clients that are signed in receive those same rates through managed settings. The `/cost` command and Claude Code's telemetry then match the gateway's spend meter. Two conditions apply. The `pricing:` key has to be present in `gateway.yaml`, and the rates go to signed-in clients. Run `claude --version` to check that a client is on 2.1.268 or later.